**Q: My loop injects a "tell the user what you're doing" message whenever my Claude agent has been silent for a few tool calls. If it still says nothing, any harm in repeating it indefinitely?**

There can be, so set a cap. If the turn remains quiet, stop after two or three reminders. Claude Sonnet 5.5 can interpret text that frequently follows tool results as a prompt injection, and these reminders sit in exactly that position. Anthropic's beta Python example for the Claude API sends each reminder as a turn-scoped system message, an instruction that lasts until the next user message. It sets `MAX_REMINDERS = 3`, sends only while `reminders < MAX_REMINDERS`, and resets `reminders` to 0 when Claude shows the user some text or a progress update.